**When `developer` grants more than `user`**

`developer` differs from `user` if a self-hosted Claude Managed Agents server forwards session metadata to other services, in request headers or in agent tokens. A `developer` can set the forwarded keys to any value. A `user` who sets one of them receives a `403` error. The receiving services might rely on those values, so reserve `developer` for people you trust to choose them, and map everyone else to `user`.